An HTTP 200 status from Claude Fable 5.2 doesn't prove that the request was fulfilled. Safety classifiers run on this model, and a request they decline still comes back as a 200 response. To detect a decline, read the `stop_reason` field and compare it with `"refusal"`. To learn which policy area triggered the decline, read the `stop_details` object in that same response.